The page footer in the Claude for Government Account portal appears at the bottom of every page of that portal, where users view their own account details. It displays the user's email address and a **Sign out** button. That button ends the session currently in use. The next sign-in may or may not ask for credentials, depending on how the agency has set up single sign-on.